**Q: When people say they "check" what Claude gives them, what do they actually do? I'm curious whether anyone has looked into it.**

Anthropic has. According to "Anthropic Education Report: How people check Claude's work", checking usually means verifying Claude's work against something external.

That finding comes from asking 129 Claude Academy participants what discernment looks like when they work with Claude. Discernment is one of the four Ds in the AI Fluency framework; the others are Delegation, Description, and Diligence. The report also found that lacking domain expertise is the biggest barrier to checking. It is available in Claude Academy's "Collaborating with AI" collection, among the Anthropic Education Reports.